Turning a rough idea or existing material into a polished presentation, document or website in minutes is the job that Gamma claims in its Claude Marketplace listing. The listing names those three formats and adds "and more." Gamma appears in the Claude Marketplace as a visual communication platform that is powered by Claude.